**An optimization with a privacy consequence**

For optimization, the Claude API temporarily holds on to one piece of a schema-constrained request after the response is returned, for as long as 24 hours counted from its most recent use. That piece is the JSON schema, which structured outputs compile into a grammar and cache separately from prompts and responses. Being stored separately, cached schemas fall outside the safeguards that message content gets for protected health information (PHI). The rule against putting PHI in a schema definition follows directly from this caching.